"Building agents: When to fold subagents into your main agent loop" is a Claude Platform article that Anthropic published on October 22, 2026. Diane Sarkis wrote it. A subagent is an agent with its own context window, tools and instructions, directed by a coordinator. The article argues that builders can often use fewer subagents and rely instead on progressively disclosed context and tools, which load fully only when needed. It says this shift can improve quality while reducing cost and latency, and it explains when and how to migrate.